A customer calls a heating and cooling company and asks whether her invoice went out and what the original quote said. The receptionist, Ken, needs both records quickly, and he also wants to leave a note on the job about the call.

The `job-lookup` component of Zapier for Home Services, a plugin in the Claude marketplace, handles both the search and the edit. Through Zapier, it finds five kinds of record: customers, jobs, quotes, estimates and invoices. It looks in Jobber, Housecall Pro, ServiceTitan or JobNimbus. Beyond reading, it adds notes or updates status, so Ken can find the caller's quote and invoice in ServiceTitan and then add his note.

Companies on other software are not necessarily excluded. The marketplace listing says the component also covers further tools, including ServiceM8, Workiz and AccuLynx.